**Moving through a Claude Code transcript and tuning the mouse wheel**

Hopping from one user prompt to another in the transcript view became a single keypress on May 11, 2026, when Claude Code 2.1.139 assigned that job to `{` and `}`. Toggling the shortcut panel went to `v`, and keyboard shortcuts were reached with `?`. For a mouse wheel that scrolled too fast or too slowly, the release offered an adjustment with a live preview, called `/scroll-speed`.